**Adopting the Resumable Messages beta: does anything change for my search cap?**

*We've relied on `max_uses` in Claude's web search tool for a long time, and we're about to start resuming turns with resumption tokens.*

Yes, the scope of the limit changes. Ordinarily, `max_uses` limits the number of searches in a single turn on the Messages API. When you resume a turn with a resumption token, `max_uses` applies to each request and not to the turn as a whole.

As a result, the turn can make more web search calls than the number you set. With `"max_uses": 5`, a turn that you resume by token can end up above five calls in total, because each request is limited separately. Resumable Messages is in beta.